Before moving an agent loop to managed infrastructure, check that its model is supported. Among IDs with a version 4 number, the supported ones are `claude-haiku-4-5-20251001`, `claude-opus-4-5-20251101`, `claude-sonnet-4-6`, `claude-opus-4-6`, `claude-opus-4-7`, and `claude-opus-4-8`. Version 5 IDs are `claude-haiku-5-5`, `claude-sonnet-5`, `claude-sonnet-5-5`, `claude-sonnet-5-6`, `claude-opus-5`, `claude-opus-5-5`, `claude-opus-5-6`, `claude-fable-5`, `claude-fable-5-1`, `claude-fable-5-2`, `claude-mythos-5`, `claude-mythos-5-1`, and `claude-mythos-5-2`. Adding `claude-mythos-preview` completes the list of models that work with the Claude Managed Agents beta.